**Q: Three-level hierarchy in Claude Managed Agents: coordinator, team leads, workers. Possible?**

No. Multiagent delegation in Managed Agents (beta) stops at a depth of 1, and the session's coordinator is the only agent that delegates. A team lead with its own workers would be depth 2.

The limit is enforced when you save the coordinator. If its roster (the agents it may delegate to) includes an agent that has the `multiagent` field set, the agent create or update fails with a validation error. That applies to either `multiagent` type, and disabling workflows on the rostered agent doesn't get it through validation. Flatten the design: roster the workers directly on the coordinator, and make sure none of them has `multiagent` set.